A release engineer runs Claude Code non-interactively with `-p` in a nightly job. A check that her organization added doesn't seem to fire anymore, and the job's stderr holds this header:

```text
Managed settings contain invalid entries, including PreToolUse/PermissionRequest hooks that are NOT loaded; fix or remove each entry:
```

The block means that a source of managed settings, the policies her organization deploys to Claude Code, holds a hook entry Claude Code can't load. That hook doesn't run.

The effect can reach beyond one entry. When a line beneath the header lists the source's `hooks` field as ignored, none of that source's hooks run. She reads each line to see whether one hook or the whole field is affected, then sends the block to her administrator, who fixes or removes the entries.